`"pause_after_compaction": True` in a Python `compact_20260112` edit makes the Claude Messages API halt once the compaction summary is generated. Threshold compaction (beta, header `compact-2026-01-12`) otherwise writes the summary and carries on with the response inside the same request, since the option defaults to `false`. The halt hands control to the client, which can add content blocks, for instance preserved recent messages or instruction-oriented messages, before the API proceeds.

```python
context_management={
    "edits": [{"type": "compact_20260112", "pause_after_compaction": True}]
}
```